**Something is off, and I don't want surprise edits**

After moving to a new laptop, Aisha finds Claude Code behaving oddly. She wants help tracking down the cause but is wary of any tool that rewrites her configuration unasked.

The bundled `/doctor` skill fits. Typed at the Claude Code prompt, it runs a setup checkup that diagnoses issues and can fix them:

```
/doctor
```

Claude reports its findings first and asks for confirmation before changing anything, so Aisha sees the problems before she approves a fix.

If she only wants to look, or prefers not to start a session at all, she runs a different command in her terminal:

```bash
claude doctor
```

The terminal form gives read-only installation diagnostics without starting a session.